**Progressive disclosure in Agent Skills**

Progressive disclosure is the way AI agents load Agent Skills, and it has three stages: discovery, activation and execution. Discovery loads only each skill's name and description at startup. Activation reads the full `SKILL.md` instructions into context when a task matches a description. Execution is where the agent follows those instructions, running bundled code or loading referenced files if needed.